`cache_creation_input_tokens` on a warmed-up Claude API loop should be about one turn's worth, not the entire conversation, and `cache_read_input_tokens` should dominate regular `input_tokens`. These usage numbers, not code review, verify prompt caching, and they need rechecking after every prompt-assembly change. Low reads suggest a cache-breaker, with two exceptions that have no fix: input that is mostly unique per-request payload, which can never cache, and misses that are artifacts of concurrent batches.